For an afternoon, the systems administrator of a farming cooperative has searched claude.ai's settings for a switch that would let agronomists reach the co-op's internal crop-trial server. No such switch exists.

What he needs is an MCP tunnel, which exposes a private Model Context Protocol (MCP) server to claude.ai as a custom connector. Anthropic enables MCP tunnels one organization at a time, and nobody inside the organization can enable them from claude.ai, whatever their role. The organization must be on the Claude Enterprise plan, and certain compliance configurations rule tunnels out.

There is a single route to access: a request to the cooperative's Anthropic account team. The request should include the organization ID, which appears in claude.ai under **Organization settings > Organization and access** (`https://claude.ai/admin-settings/organization`).